**Decision Guide: The Zoom Video SDK Global Is Missing**

In a web app built on the Zoom Video SDK, the errors "ZoomVideo is not defined" and "WebVideoSDK is not defined" mean that the SDK global is unavailable. The troubleshooting guide in the partner-built Zoom plugin for Claude (anthropics/knowledge-work-plugins) gives two causes: a network or ad blocker blocking the `source.zoom.us` content delivery network (CDN), or an ES module loading before the SDK script.

**If `source.zoom.us` is blocked,** a self-hosted copy can serve as a fallback, but only if that is permitted and the version can be kept in sync with the SDK being targeted.

```bash
curl "https://source.zoom.us/videosdk/zoom-video-2.3.12.min.js" -o public/js/zoom-video-sdk.min.js
```

```html
<script src="js/zoom-video-sdk.min.js"></script>
```

**If the module loads before the script,** wait for the global. This helper checks every 100 ms and rejects with "SDK failed to load" once the timeout passes, which defaults to 10000 ms.

```javascript
function waitForSDK(timeout = 10000) {
  return new Promise((resolve, reject) => {
    if (typeof WebVideoSDK !== 'undefined') {
      resolve();
      return;
    }
    const start = Date.now();
    const check = setInterval(() => {
      if (typeof WebVideoSDK !== 'undefined') {
        clearInterval(check);
        resolve();
      } else if (Date.now() - start > timeout) {
        clearInterval(check);
        reject(new Error('SDK failed to load'));
      }
    }, 100);
  });
}

await waitForSDK();
const ZoomVideo = WebVideoSDK.default;
```

**If `ZoomVideo.createClient()` fails with the CDN build,** check the name. That build exports `WebVideoSDK`, not `ZoomVideo`, so the code has to set `const ZoomVideo = WebVideoSDK.default;` first, with `.default` included. Apps that install through NPM write `import ZoomVideo from '@zoom/videosdk';` instead.